**Does setting up CMEK cover the data we already have on Claude Platform? What about cache?**

Neither is covered. Customer-managed encryption keys (CMEK) on Claude Platform leave these categories encrypted with Anthropic's key:

- **Existing data:** anything written before your key takes effect.
- **Data that isn't at rest.**
- **Short-lived data:** data with a TTL (time to live) shorter than 24 hours.

Cache is an example of data left out by the last two categories. For older data, the dividing line is the moment your key takes effect: message content written before then stays under Anthropic's key, while message content written afterward is encrypted with yours.